A single `allow` statement is enough to turn a scope into an allowlist in the Claude Office add-in: once one exists for a given action and resource type, that pair becomes default-deny. Conflicts resolve toward blocking, since a matching `deny` beats a matching `allow`. One matching identifier in a resource is sufficient, as is one matching statement, because both levels combine with OR. A resource whose `identifiers` list is empty matches nothing, and text in `description` only surfaces in UI copy and telemetry. These are the evaluation rules of the `access_policies` setting.